Priya administers her company's Claude Enterprise account and is tired of sorting hundreds of employees into teams by hand. She wants to know whether a script can manage those teams and the people in them.

The Claude API's beta organization endpoints for RBAC Groups, which are named groups of Users in a Claude Enterprise tenant, cover this work. All of them sit under `/v1/organizations/rbac_groups`. Five act on the groups themselves: create, list, retrieve by ID, update the name, and delete. Three more, under `/v1/organizations/rbac_groups/{rbac_group_id}/members`, list a group's members, add a User and remove a User.

Priya should note one limit before writing her script. Groups provisioned by an identity provider carry source type `"scim"`. The API cannot rename them or change their membership, and it cannot delete them while a directory is connected.